**New to this: my MCP server sometimes asks the user for input mid-call (elicitation). How do I answer those prompts during an mcpdo load test?**

You can't. An elicitation is the server's request for input during a call, and no call can be answered while an `mcpdo tools/call --load` run is underway. Any server that elicits during the run will see every one of those requests cancelled.

To avoid that, stop the server from asking in the first place by turning elicitation off when you open the connection, using `connect --elicit off`. Then start the load run on that connection.